The rubber-stamp fraction is a measure defined in the `handoff` skill of Anthropic's On-Call Kit (anthropics/oncall-kit), a kit in which Claude posts a first-pass diagnosis when an alert fires and a human decides what to do. It is the share of diagnoses acted on with no recorded verification step. The skill treats it as the early warning that humans have stopped cross-examining diagnoses, and it is reported weekly under "On-call health" in the handoff message, with a reference to `eval/replay.md`.